**I assumed the OAuth Client ID Metadata Document spec was a finished standard when MCP picked it up. Right?**

No. When SEP-991, the Model Context Protocol proposal created 2025-07-07, was written, the referenced specification, draft-parecki-oauth-client-id-metadata-document-03, was only a draft. It lets a client use an HTTPS URL to a JSON metadata file as its client ID. Bluesky had implemented it, but it had not been ratified and had little adoption beyond that platform. The proposal warned that the specification could change and could contain flaws or implementation problems that had not yet appeared. The authors stated an intention to follow later drafts and any final standard while keeping disruption and breakage for existing implementations low. For today's requirements, check the current MCP specification.